An integration developer at a bicycle manufacturer, Ravi, is shutting down an experiment in which a Claude agent on AWS reached the company's internal tools. He has forgotten which tool servers were wired to it and is about to dig through old chat messages.

The response from the beta Archive Agent endpoint of Claude Managed Agents on Amazon Bedrock (`POST /anthropic/v1/agents/{agent_id}/archive`) has an `mcp_servers` list covering the agent's MCP (Model Context Protocol) servers. The entry in Anthropic's example response is:

```json
{
  "gateway_arn": "arn:aws:bedrock-agentcore:us-east-1:111122223333:gateway/example-gateway-a1b2c3d4e5",
  "name": "example-mcp",
  "type": "aws_agentcore_gateway"
}
```

Its `type` is `aws_agentcore_gateway`, its `name` labels the server, and `gateway_arn` is the Amazon Resource Name of the gateway. Ravi prints `name` and `gateway_arn` for each entry. In that example, the name `example-mcp` also appears under `tools` as `mcp_server_name`.